Replies from a restaurant's table-booking agent have felt slower since last week's infrastructure change. The agent still has `speed` set to `"fast"`, its turns complete, and no error has been logged. What changed was the inference provider: the self-hosted Claude Managed Agents server moved from `anthropic` (the Claude API) to `bedrock`.

When a server stops accepting fast mode for a model, as can happen after a provider switch, existing agents that request it run at standard speed with no error. Fast mode is off by default with `bedrock`, which matches the symptom.

The remedy depends on the new provider. If `bedrock` serves the agent's model in fast mode, the developer sets `fast_supported` to `true` in that model's entry. If it doesn't, the field should come off the agent. Had the move been to `vertex`, fast mode would not be available at all.